**Q: Older versions are usually the bargain tier, right? A user of my app typed "cheapest sonnet", so I was going to route them to Sonnet 4.6.**

Route that request to `claude-sonnet-5-6` instead. Asking for the "cheapest sonnet" doesn't lead to an older Claude Sonnet version. It resolves to Claude Sonnet 5.6, exactly as "newest sonnet" and "latest sonnet" do, and the same holds for any other attribute phrasing, meaning a description attached to the Sonnet name in place of a version number.

An earlier Sonnet comes into play when the user names its version. "Sonnet 4.6" gives `claude-sonnet-4-6`, "sonnet 5" gives `claude-sonnet-5`, and "sonnet 5.5" gives `claude-sonnet-5-5`. A user who asks only for something "cheap", without mentioning Sonnet, gets Claude Haiku 5.5 (`claude-haiku-5-5`).